# Public Holdings: a Public investment portfolio inside Claude

Public Holdings is a connector that appears among the plugins in the Claude marketplace. Its purpose is to bring a user's investment portfolio at Public directly into Claude. The listing carries the tagline "View your Public portfolio, market data and preflight trades" and offers an "Add to Claude" button.

Three activities are named for the connector. A user can check holdings, research assets and preflight trades, and all three happen from inside Claude. They extend across four asset classes: equities, options, bonds and crypto.

The marketplace listing also makes a statement about cost. It says that there are no commissions, and that users can earn rebates on every stock and ETF (exchange-traded fund) options contract that they trade. The rebate claim is tied to those options contracts, and the listing gives no amount for the rebate.

A further claim concerns convenience. In the listing's own words, users can "Bypass the friction of switching apps, and execute your entire investing strategy with simple prompts in plain English." Like the statement on commissions and rebates, this is the listing's description of what the connector offers.

Read together, these statements describe a connector with a defined scope. The portfolio that it brings into Claude is the user's Public portfolio, the named activities are checking holdings, researching assets and preflighting trades, the markets are equities, options, bonds and crypto, and the way of working that the listing advertises is a prompt written in plain English.